Two signs suggest that an agent on Claude Platform should stop loading every tool definition upfront. One is a tool count that has reached 10 or more while most of the tools aren't needed every turn. The other is a baseline level of context usage that has grown large enough to notice. Either sign points to tool search, which lets Claude discover tool definitions when it needs them.